**Q: 403 when updating a Claude workspace member's role. Any named error code for that status?**

There is one: `sandbox_egress_restricted`. The Claude API's Update Workspace Member endpoint, a beta organization endpoint that changes a User's role in a Workspace through POST `/v1/organizations/workspaces/{workspace_id}/members/{user_id}`, can fail with HTTP status 403 and that code. To see whether it is the failure you hit, look at `error.details.error_code` in the response body. The endpoint's other specific code, `workspace_member_limit_exceeded`, comes with status 400 instead. Update Workspace Member can also return the general HTTP errors that apply to any Claude API method, so confirm the code in the body instead of inferring it from the 403.